`claude -p --resume <session-id>` continues a Claude Code session whose tool call a `PreToolUse` hook paused with `"defer"`. Before running it, the calling process reads `deferred_tool_use` from the result and collects the answer in its own UI. The resume uses the same permission host, the component that receives prompts, such as an MCP tool passed with `--permission-prompt-tool`. The same call fires `PreToolUse` again, the hook returns `permissionDecision: "allow"` with the answer in `updatedInput`, and the tool executes so Claude continues.